**Could someone show a full Python request that switches Claude to short answers partway through a chat while my cached system prompt stays untouched?**

Use a mid-conversation system message: a `system`-role entry appended after the newest user turn. With the Anthropic Python SDK:

```python
response = client.messages.create(
    model=MODEL_ID,
    max_tokens=16000,
    system=[{"type": "text", "text": STABLE_SYSTEM, "cache_control": {"type": "ephemeral"}}],
    messages=history + [
        {"role": "user", "content": user_message},
        {"role": "system", "content": "Terse mode enabled - keep responses under 40 words."},
    ],
)
```

`MODEL_ID` must be a model that supports mid-conversation system messages. `STABLE_SYSTEM` is your fixed prompt, marked for caching with `cache_control`; `history` holds the earlier turns, and `user_message` is the new input. The terse-mode instruction travels in `messages`, so the cached top-level `system` is the same as on earlier requests.